**Q: Prior Authorization Review skill: extraction confidence is a plain average and the warning kicks in under 60%, correct?**

A: Correct. During clinical data extraction, which is Step 3 of the Intake & Assessment subskill in the anthropics/healthcare repository, overall confidence is calculated as the average of the extraction confidence scores. When that average falls below 60%, the skill instructs Claude to warn the user about low confidence. An average of 55% would trigger the warning, while 60% itself would not, because the condition is written as "< 60%". The percentage also appears in the brief summary Claude displays: "Clinical data extracted (Confidence: [X]%) - Found chief complaint, [count] key findings, [count] prior treatments".